A developer of a board-game rules arbiter added a "connection lost" banner that appears whenever the stream from Claude goes quiet for a moment. Since the app began showing a summary of Claude's reasoning, requested with `thinking={"type": "adaptive", "display": "summarized"}`, the banner flashes during healthy replies, and then a whole paragraph lands at once.

This rhythm is expected when streaming thinking summaries on the Claude API. The summary text, delivered in `thinking_delta` deltas, comes in bursts: a large chunk may arrive, then nothing for a while, then another chunk. A quiet stretch between chunks is therefore normal for thinking, and the banner should not treat it as proof of failure. The display should also accept a long piece of text in one update.

Claude Opus 5.6 and Claude Sonnet 5.6 add a separate delay: their summary arrives only after the reasoning ends.